# Decision guide: reading Claude's JSON in Python and TypeScript

JSON outputs (`output_config.format`) make Claude answer in JSON that follows a schema, and the JSON arrives in a `text` content block. The Python and TypeScript SDKs for the Claude API offer parse helpers that read it for you. The steps below decide whether to use a helper and what to verify afterward, on a supported model such as `claude-opus-5-6`.

**Step 1: Does the request include a server tool, such as web search?**

| Request | Call to use | Where the JSON is read |
|---|---|---|
| No server tools | The parse helper | The helper reads the first `text` block |
| With server tools | `client.messages.create()` | Your code reads the last `text` block |

The split exists because a response that involves a server tool can have several `text` blocks. An earlier one may contain prose, or even JSON, that Claude wrote around the tool call. Since the Python and TypeScript helpers take the first `text` block, they can land on that material instead of the answer.

**Step 2: Did the response finish normally?**

Look at the stop reason, which reports why the response ended, before parsing anything. A refusal can end a response early, and so can the token limit.

**Step 3: Does the schema promise things the API leaves unchecked?**

String lengths are not enforced, and neither are some nonstandard JSON Schema keywords. If a `headline` field must fit in 80 characters, application code has to measure it. Strict tool use (`strict: true` on a tool), the other structured outputs feature, has the same gap for tool inputs.